**Q: In Step 2 of the Claude Code Migration Kit, the pilot passes if the translated code comes out well, correct? And how is it different from the bakeoff?**

No, the pilot is graded on obedience to the rules, not on output quality. It runs the production pipeline exactly as the later fan-out of parallel translation agents will run it. The bakeoff is a separate exercise with two translators working in separate contexts. One follows the rulebook, the document that settles translation decisions in advance, and the other never learns that the rules exist. A diff inspector then compares the two translations and turns every difference into a verdict on a rule. Both exercises happen before any fan-out, through `prompts/03-stress-test.md`.